To stop Anthropic staff from reviewing automated safety monitoring findings for a Claude Platform workspace on Anthropic-managed storage, choose **My organization** under **Who reviews flagged cases?** in the Claude Console. Picking **Anthropic** has the opposite effect. The choice is available only if the Console displays that question. What it switches is called Anthropic Human Review, and the new selection may need as long as 2 hours before it applies. Claude Platform here means the Claude API as set up in the Claude Console.